What the Claude Messages API calls a message thread is a conversation that the server retains briefly, so the client does not have to resend it. The feature is in beta. Your first request carries everything: the full conversation, the system prompt and the tools. Every request after that carries two things in place of the history, namely the new messages and the `id` of the previous response. Before the model is called, the API reassembles the whole conversation on its side. The response format does not change, and you receive the usual message.